**Identifying a deleted invite in Anthropic's beta organization API**

Two fields describe a deleted invite in Anthropic's beta organization API: one states what kind of object was deleted, and the other states which Invite it was. The first is `type`, fixed at `"invite_deleted"` for Invites. The second is `invite_id`, a string containing the Invite's ID. Both belong to the object named `InviteDeleteResponse`.

```
InviteDeleteResponse object
  type: "invite_deleted"
  invite_id: string
```